**Q: I assumed LLM graders just check whether the wording matches. In the Claude Cookbook RAG evaluation, did rephrased answers get failed?**

Generally not. In the recorded run of the July 2, 2024 Claude Cookbook guide "Retrieval augmented generation", the judge (Claude 3.5 Sonnet) graded on substance. Answers that phrased things differently from the reference, or added detail that didn't contradict it, usually passed.

What cost points was omission. When a generated answer left out a critical piece of the reference answer, the judge marked it incorrect even if everything else was accurate. One answer described `tool_use` and text streaming deltas correctly but failed because it never mentioned that `tool_use` events may arrive with delays between them.